**Q: Shortest possible curl to check that my key works for skill analytics?**

The Claude API's Get Skill Usage endpoint can be called with two headers and no query parameters:

```bash
curl https://api.anthropic.com/v1/organizations/analytics/skills \
    -H 'anthropic-version: 2026-10-21' \
    -H "Authorization: Bearer $ANTHROPIC_API_KEY"
```

One header sets the API version and the other carries your key. Parameters such as `date`, `ending_date`, `filter[]` and `group_by[]` are optional, so you can add them later to pick a day, narrow the results or break them out by member, RBAC group or product. Your organization must be on a Claude Enterprise plan, and the key in `ANTHROPIC_API_KEY` needs the `read:analytics` scope.